**What stays behind from a project with a main chat and threads**

A claude.ai project that has a main chat and threads, importable in Claude Desktop on third-party (3P) 20.24353.0 or later, arrives without its files or scheduled tasks. Its memory comes along if **Bring Claude’s memory too** is selected in the import wizard, except for notes that the import can't match to one project. An export from a Team or Enterprise plan has neither the project's instructions nor its memory.